A team lead at a small biotech has committed to one cell line and one delivery method, and he wonders what the team would do if either stopped being workable. Phase 7, Scenario Planning, of the Parameter Fixation Strategy reference in Anthropic's bio-research plugin plans for exactly that. A fixed parameter is a project choice marked as one that must stay, and this phase asks what happens if it becomes untenable.

For each fixed parameter he names it and fills in four fields:

- **Why it's fixed:** his reason
- **Risk if this fails:** what breaks
- **Contingency:** what he could float, or leave open to change, instead
- **Alternative project:** what the work would be if he fixed something else

The template shows blocks for Fixed Parameter 1 and Fixed Parameter 2, so he completes one for the cell line and one for the delivery method.